The thinking display value `"summarized"` makes the `thinking_delta` events of a Claude Messages API stream carry a summary of Claude's reasoning. Depending on the model, the summary streams while Claude thinks or arrives after the reasoning ends. It has to be chosen on Claude 4.7 and later models and on Claude Mythos Preview, where the setting defaults to `"omitted"` and streamed thinking deltas carry no text.